**When a public page from outside your organization won't load for Claude**

A publicly shared artifact, meaning a live claude.ai page published from Claude Code, has extra conditions when it comes from a different organization. Feature-flag fetching has to be on, and you get asked for approval first, in auto mode too. If the session has no way to ask, as in `bypassPermissions` mode, an artifact of this kind that you haven't approved in the current conversation can't be read. These rules apply to reads by Claude Code's Artifact tool.